# Where should the logic live? A decision guide for three settings

An application on Claude Models on Google Cloud (Anthropic managed) can place behavior in the workspace, in the request, in a system message or in the SDK client. The platform is run by Anthropic and tracks first-party Claude API availability apart from listed exceptions, so Vertex AI's support status does not settle these choices. All three settings below have platform-specific entries.

**If inference must stay in the US, put it in the request.** The workspace is not an option, because its geo settings are read-only. Each request sets `inference_geo` to `"us"` and is billed at 1.1x. Leaving the field out gives `"global"`.

**If effort should change within a conversation, put it in a system message.** A system message's `output_config` can set `effort` per message. This is a beta feature, available here on Claude Fable 5.2 and 5.1, Claude Mythos 5.2 and 5.1, Claude Opus 5.6, 5.5 and 5, Claude Sonnet 5.6 and 5.5, and Claude Haiku 5.5.

**If you need fallback handling, try the server first and keep the client ready.** The server-side `fallbacks` field is in beta on this platform, and its `"default"` form is included on Claude Sonnet 5.5. Should the API reject the field, remove it from the request and use `BetaRefusalFallbackMiddleware` from the SDK.

**If the setting is not among the exceptions, ask what the first-party Claude API does.** That answer carries over to this platform.